Enterprise single sign-on (SSO) setups and custom workflows each have their own way of creating Zoom users, according to the Zoom plugin in the anthropics/knowledge-work-plugins repository. Where an enterprise uses SSO, the new account is an SSO user activated by SSO login, and the action for it is `ssoCreate`. Where a custom workflow creates the user without email and activates the account manually, the plugin's user-and-meeting creation guide names `custCreate`.